**Q: A line started out as path B, but the prior model wasn't available and it fell back. What does `geometry_path` say on the claude-for-manufacturing geometry estimate?**

It says `C2`, and `origin` is `built_from_drawing`. The field records the path that actually ran, so a line planned as path B (adapting a prior part's model) that fell back is recorded as C2, where the model is generated from the drawing.

The allowed values of `geometry_path` are `C2`, `C1`, `B`, `A` and `none`. The estimate carries the value over from the intake form's own `geometry_path`, after any reclassification made at step 7 of the `rfq-to-quote` skill.